Irina Kowalczyk, a site reliability engineer on Claude Platform on AWS, worries that a mistake in an encryption key's policy might go unnoticed for days, so she has sketched a separate job to test the key after setup. The platform already performs a check at the moment that matters. A customer-managed encryption key (CMEK) is linked to a Workspace through `external_key_id`, a field of the Claude API's beta Create Workspace endpoint (`POST /v1/organizations/workspaces`). On Claude Platform on AWS, the key is validated against that Workspace when it is attached, and a problem with the key policy comes back as an error on the very request that attaches it. Irina's automation should inspect that response, and when it reports a key-policy error, she corrects the policy in AWS KMS.